**Declaring Claude Code plugins directly in settings.json**

*I was told the plugin entries for a Claude Code marketplace always have to live somewhere outside my settings. That feels heavy for two or three entries. Is that still true?*

That is out of date. On March 19, 2026, Claude Code 2.1.80 added a plugin marketplace source called `source: 'settings'`. With it, you declare the plugin entries inline in settings.json, so the list sits in the settings file itself. You need 2.1.80 or later for this source type, and `claude --version` tells you which version is installed. The same release also simplified plugin install tips, which moved from a two-step flow to a single `/plugin install` command.